**The `multiagent.agents` array holds advisors and specialists together**

`multiagent.agents` is the roster of an agent in Claude Managed Agents (beta, `managed-agents-2026-04-01`). Ordinary members of the roster are specialists, agents that a coordinator delegates work to. The advisor entry, which names a stronger model to consult mid-turn, goes in the same array. A coordinator whose roster has both can delegate and consult within one session.

```python
multiagent = {
    "type": "coordinator",
    "agents": [
        "agent_01Res...",  # a specialist
        {"type": "advisor", "model": "claude-opus-5-5"},
    ],
}
```